The solo developer of a knitting app wonders whether Claude can make sense of photographed stitch charts, and would like to find out before writing any integration code. Claude vision can be tried in two places without composing an API request.

On claude.ai, a chart photo can be uploaded the same way as any file, or dragged and dropped straight into the chat window, followed by a typed question. In the Claude Console, the Playground at platform.claude.com/playground lets the developer add images directly to any **User** message block.

Once the experiments look promising, the third route is the Messages API, where each picture becomes an `image` content block with a base64, URL or Files API source. Only base64 is available on Amazon Bedrock and Claude Models on Google Cloud (Google managed).